**Bash allow rules in Claude Code 2.1.347**

Bash allow rules such as the two below stopped covering their commands when `xargs` runs them, a breaking change in Claude Code 2.1.347. Those runs ask for permission, or are refused in `claude -p`.

```
Bash(rm *)
Bash(sed *)
```

A second breaking change affects Agent SDK apps and Claude Code GitHub Actions. There, read-only Bash commands that contain shell syntax, such as `$` or brackets, need the app's permission or a `Bash` allow rule.